A grant coordinator at a community theater knows what she needs by Friday: a finished budget summary built from scattered spreadsheets and notes. She has no wish to spell out every intermediate step.

Claude Cowork is designed for this kind of handoff. In Anthropic's words, "You define the goal. Claude figures out how to get there." She chooses the files and tools Claude may use, states the outcome she wants, and Claude completes the multi-step task from start to finish inside those chosen files and tools.

She can reach Cowork on desktop, on the web, or on mobile. Claude shows each step it takes, including the files it opens and the choices it makes, so she can redirect it along the way and review the result at the end.